A developer is configuring an outbound proxy that strips any request header not on an allow list. One of the calls passing through it retires MCP tunnels, and she needs to know which Anthropic-specific headers to let through.

The call is the Archive Tunnel endpoint of the Claude API, `POST /v1/tunnels/{tunnel_id}/archive`. It accepts two optional string headers, `anthropic-version` and `anthropic-workspace-id`. Alongside them sits `anthropic-beta`, which must carry `mcp-tunnels-2026-06-22`, because the Tunnels API requires that value. The API is in research preview and may change without a deprecation period.

She adds all three names to the allow list, together with the `Authorization` header that holds the API key as a bearer token. For testing she picks a tunnel that nobody needs, since archival is irreversible.